Async tools and scheduled deployments get different treatment when self-hosted Claude Managed Agents is rolled back from 0.20.0 by redeploying an older release. A session that uses async tools can have its turns fail on the old release, so let it finish and then archive it while 0.20.0 is still running. Scheduled deployments need no change, although they don't run until you upgrade again.